**Which dependency gives me Claude in Java, and what does a request look like?**

*Longtime JVM developer here. I just need the coordinates and a working example.*

The Anthropic Java SDK is on Maven Central as `com.anthropic:anthropic-java`. Add it with this line:

```kotlin
implementation("com.anthropic:anthropic-java:3.27.0")
```

You obtain a client from `AnthropicOkHttpClient.fromEnv()` and assemble the Messages API request with the `MessageCreateParams` builder:

```java
import com.anthropic.client.okhttp.AnthropicOkHttpClient;
import com.anthropic.models.messages.MessageCreateParams;
import com.anthropic.models.messages.Model;

static void main() {
    var client = AnthropicOkHttpClient.fromEnv();
    var message = client.messages().create(MessageCreateParams.builder()
        .model(Model.CLAUDE_OPUS_5_6)
        .maxTokens(1024)
        .addUserMessage("Hello, Claude")
        .build());
    IO.println(message.content());
}
```

`Model.CLAUDE_OPUS_5_6` chooses Claude Opus 5.6, `maxTokens(1024)` sets the token value, and `addUserMessage` takes the user's text as a string. In the Java SDK both `messages()` and `content()` are method calls, so the reply comes from `message.content()`.